Beta features on Claude Platform on AWS are accessed with the standard `anthropic-beta` header, the one already used on the Claude API. Anthropic operates both platforms, which is why most new features and beta headers become available on the AWS offering without a separate integration step. "Most" has limits: the platform's documented feature limitations list the exceptions.